**`archived_at`, `resource_arn`, `status` and timestamps in the List Sessions (Amazon Bedrock) example**

`archived_at`, `resource_arn`, `status`, `created_at` and `updated_at` take these values in the example response of List Sessions, the beta Claude Managed Agents endpoint on Amazon Bedrock:

```json
{
  "archived_at": null,
  "created_at": "2026-03-15T10:00:00Z",
  "resource_arn": null,
  "status": "idle",
  "updated_at": "2026-03-15T10:00:00Z"
}
```

A null `archived_at` means the session is not archived. A null `resource_arn` means the session was created without an ARN of its own. `"idle"` is one of four statuses, along with `"rescheduling"`, `"running"` and `"terminated"`.